`model`, `max_tokens`, `stop_sequences`, `stream`, `metadata` and `service_tier` are free to differ when a Claude API retry redeems a fallback credit token (beta) from a refused request. `fallbacks` is treated the opposite way and must be removed from the retry. `speed: "fast"` falls in between: the retry may drop it but never add it, and may keep it only if the fallback model has fast mode.